**Q: I'm new to single-agent-loop-kit and just opened the support-desk `example-run/as-tool/` folder. What am I looking at?**

It holds the records of a run in which the `diagnostics` subagent was called as a tool. `plan/PLAN.md` is the plan the session wrote: verdicts, the eval and its gaps, the break map, the baseline run, and the one change under "Item 4". `plan/inventory.tsv` has one row per subagent with the evidence behind its verdict. `results/probe/` holds two conversations run before the baseline, on which the first token estimate rests. Each variant has a results folder: `results/baseline/`, `results/v1/`, `results/baseline-t01-t10/` and `results/v1-t01-t10/`. Finally, `as-tool-diagnostics.diff` is the code change behind v1, and it applies to the example as it is now.